# Worked example: a generated file returns 404 in the Compliance API

An export job using Anthropic's Compliance API queued a tool-generated file from a claude.ai chat. Fetching its content later fails with a 404 `not_found_error`:

```text
Generated file content not found: 'claude_gen_file_01TbR8wAcCeFhJkLnPqStUvX'
```

The wording could have differed without changing the procedure. The content endpoint may say `File content not found`, the metadata endpoint says `Generated file not found`, and either may answer `File not found` or `Chat conversation not found`. For a `claude_artifact_version_...` ID, either artifact endpoint says `Artifact version not found`.

The job calls Get chat messages for the chat the ID came from. Three outcomes are possible, and the first match applies.

**Outcome A: the chat is marked deleted.** Here the lookup succeeds with `deleted_at` populated and the message content absent, which is how a chat deleted by a user in claude.ai appears. Generated files and artifacts are usually deleted with their chat. The content is gone, so the job removes the ID from its queue. A `claude_chat_deleted` activity naming the chat leads to the same action.

**Outcome B: the lookup returns 404.** The chat may have been hard-deleted through the API, removed by the organization's retention policy, or held by an organization the key cannot read. The job checks the ID against a recent `claude_chat_created` or `claude_chat_viewed` activity. It does not wait for a `claude_chat_deleted` record, because retention-policy deletions leave none in the Activity Feed.

**Outcome C: the chat is not deleted.** The job searches the `generated_files` and `artifacts` arrays on the chat's messages. A file missing from them might have been deleted on its own.